**Kostiantyn Vlasenko's workspace**

Kostiantyn Vlasenko, creator of the iOS stress management app Respiro, described his workspace by share of time in the Claude Code Day Zero Questionnaire, part of his May 1, 2026 profile in Anthropic's "Day zero: founder stories" series. He said he spent about 70% of his working time on a MacBook connected to an external monitor, keyboard and mouse. When he was away from home he used just the laptop, which came to around 20%. His phone took about 10%, usually at moments when he got an idea and didn't want to wait.